If your resume lives in Google Drive, there is no need to export it as a PDF and upload it before asking Claude for career advice. Claude can open the document where it already sits. The setting that makes this possible is the Google Drive integration: toggle it on, and Claude reads the resume straight from Drive when analyzing it against the roles you want.